An engineer designing a document pipeline has a limited budget and can't decide which steps deserve the strongest model. EvenUp, whose AI platform serves personal injury law firms, settles this by asking where a mistake could hide. In Anthropic's case study, everyday extraction runs on Claude Sonnet or Claude Haiku. Opus, with Claude Opus 4.8 named for the deepest reasoning, takes jobs where polish could conceal an error, such as making sure a document's argument holds together. Emre Yamangil, EvenUp's Principal Machine Learning Engineer, explained the logic: "If a model gets a date wrong, that's easy to catch." Attorneys and staff can check the source page. A subtly wrong argument, he said, "looks just as confident and polished as a correct one." The engineer can sort her own steps the same way, by how easily a person could verify each output.